# Matching task IDs in a Python Agent SDK progress tracker

In a Claude Agent SDK session that has the task-tracking tools, Claude's todo list reaches your code as structured tool calls such as `TaskCreate` and `TaskUpdate`. As of Claude Code v2.1.268, those tools come by default only with Claude Opus 4.7, Claude Sonnet 4.6, Claude Haiku 4.5 and earlier models, and other models need an opt-in.

A Python application built on `claude_agent_sdk` that maintains a live display, as opposed to a log of events, can hold its state in a `TaskTracker` class. The class keeps a dict of tasks keyed by task ID and redraws a progress summary whenever something changes.

Keying by ID raises a difficulty: the input of a `TaskCreate` call doesn't contain the ID that the task is assigned. The ID arrives with the result, so the tracker listens to two kinds of message. Calls are `ToolUseBlock` items in `AssistantMessage.content`. Results are `ToolResultBlock` items in `UserMessage.content`, which the tracker iterates only after confirming that the content is a list.

A second dict, `pending_creates`, bridges the gap. The call's `subject` and `activeForm` wait there under `block.id` until a result with an equal `tool_use_id` shows up. The `UserMessage` carrying that result has the tool's structured output in `tool_use_result`, a plain dict of the form `{"task": {"id": ..., "subject": ..., "description": ...}}`.

```python
if isinstance(message, AssistantMessage):
    for block in message.content:
        if isinstance(block, ToolUseBlock) and block.name == "TaskCreate":
            self.pending_creates[block.id] = {
                "subject": block.input.get("subject", ""),
                "activeForm": block.input.get("activeForm") or block.input.get("active_form"),
            }
if isinstance(message, UserMessage) and isinstance(message.content, list):
    for block in message.content:
        if isinstance(block, ToolResultBlock):
            create = self.pending_creates.pop(block.tool_use_id, None)
            if create is None or block.is_error:
                continue
            task = (message.tool_use_result or {}).get("task") or {}
            if task.get("id"):
                self.tasks[task["id"]] = {**create, "status": "pending"}
                self.display_progress()
```

From then on, `task["id"]` is the key under which the task is stored and updated.